MCP Events, the Model Context Protocol extension for subscribing to upstream events, is in Beta. Its proposal, SEP-3415, has reached Final status, so the two labels differ: the proposal is Final while the extension itself is still Beta. The Tasks and Events Working Group maintains the extension. The complete specification lives on GitHub in the `modelcontextprotocol/ext-events` repository.